Between meetings, an in-house attorney at a software company needs to know when a departing engineer's last paycheck is due. A long document would not help.

The wage-hour-qa skill in the employment-legal plugin of Anthropic's claude-for-legal repository specifies conversational Q&A, not a memo, in this shape:

```
**[Jurisdiction]:** [The researched rule, one paragraph, with pinpoint cite
and currency note.]

[If close call or shifting law: the flag.]

[If the answer differs in other footprint jurisdictions: one line noting that,
and whether the differences are material.]
```

The footprint is the set of states and countries where the company has employees. The answer applies only to the jurisdiction identified, because wage-hour rules, exemption thresholds and final-pay timing vary materially by state and country, and many rules index or change year over year. If the engineer works elsewhere, the answer may not apply as written.